**Our admin controls plugins and hasn't made Litigation Legal available. Does that mean I can't do research memos in Claude Cowork yet?**

You can go ahead without it. The Litigation Legal plugin is the suggested starting point for drafting a legal research memo in Claude Cowork, but the step is optional. If your admin manages plugins and Litigation Legal is not available to you yet, skip it. The research memo prompt, which asks Claude to surface case law and regulatory guidance via Thomson Reuters, draft a structured memo and cite every proposition to its source, works without the plugin.